# Runbook card: pushing a `config/` edit to an MCP tunnel on Docker Compose

**Applies to:** a Claude Enterprise MCP tunnel that runs on Docker Compose. Two containers matter here: the proxy (`mcp-proxy`) and the tunnel client (`tunnel-client`). Work from the install's deployment directory.

**1. Save the edits in `config/`, then rebuild the pair.**

```bash
docker compose stop tunnel-client &&
  docker compose up -d --force-recreate mcp-proxy tunnel-client &&
  sleep 5 && docker compose logs mcp-proxy
```

Do not shorten this to a proxy restart. Restarting `mcp-proxy` by itself can cut calls that are still open, which is why both containers are created again in one command.

**2. Read the proxy output that the command prints.** Look for `mcp-proxy listening`.

* Present: go to step 3.
* Absent: run `docker compose stop tunnel-client` so that the host stops taking requests. Correct the error, then run the complete command from step 1 again, all of it and in the same order.

**3. Read the tunnel client's log.**

```bash
docker compose logs tunnel-client
```

Two conditions must both be true: `relay authenticated` appears, and no line says `at capacity`. When either one fails, look up the cause among the tunnel client errors.

**4. Send a real tool call through the tunnel.** This test closes the change. Skip it only when you ran this card as one step inside another procedure, in which case you return to that procedure.